**Q: I saw something called Exotool while browsing Claude plugins. What is it for?**

Exotool is a plugin listed in the Claude plugin marketplace at claude.com/marketplace/plugins/exotool. Its listing says it lets you build secure, full-stack PWAs by describing them. PWA stands for Progressive Web App. "Full-stack" here covers both halves of the app, because Exotool compiles device-side code and server-side code. You explain the app that you want, Claude designs its screens, logic and stored data in your Exotool account, and Exotool turns that design into code. The word "secure" is the listing's own description of the apps that it produces.